A thesis adviser hears from his student that months of work have boiled a conjecture down to one last estimate. Before celebrating, he wants to be sure the remaining estimate is really easier than the starting problem.

The verifier patterns file in Anthropic's math-olympiad plugin (claude-plugins-official repository) has a check for this, Pattern 18, "Tautological reduction". When a reduction chain ends at "estimate X would finish it," substitute the chain's own already-proven identities into X. The adviser takes each identity proved along the way and plugs it into the final gap. Recovering the starting conjecture, or something at least as strong, means the chain went in a circle.

In the file's example, the claim is "Suffices to show ∫|P|² ≤ C·H", but the chain itself proved ∫|P|² = H + 2Re(OD') exactly. X is then the original conjecture plus a cosmetic shift, not a reduction.